An operator of a self-hosted Claude Managed Agents server may need to cap one task's spending on model requests, halt work running in the background, or enforce a rule against agent-written code executing outside a sandbox. Each of these needs is a reason to adjust dynamic workflows, the beta feature in which an agent scripts the launch of many other agents. The feature ships enabled. An organization that accepts agent-authored code running without a sandbox should keep it enabled.